**Q: If I upload our desktop extension in Claude's organization settings, it gets pushed to everyone's Claude Desktop automatically, right? And will other companies see it?**

Neither happens. When you upload a desktop extension (a local MCP server for Claude Desktop) on a Team or Enterprise plan, Claude adds it to your organization's connectors, and members then install it themselves from the directory. Plan to send them the installation steps.

The extension you upload is only for your organization. One requirement to check beforehand is that the `name` in its `manifest.json` needs to be unique. If your allowlist of approved extensions is on, also add the uploaded extension to it so that members can install it.